Priya runs a nightly Python job that asks Claude to summarize build logs. Whenever something breaks, her bare `except Exception` writes the same unhelpful line, so she cannot tell a missing install from a garbled response.

The Python Agent SDK (`claude_agent_sdk`), which drives Claude Code from Python, exports distinct error types for this. She can import `CLINotFoundError`, `ProcessError`, `ResultError` and `CLIJSONDecodeError`, then wrap the `async for` loop over `query()` in a `try` block. Catching `ResultError` requires Python Agent SDK 0.2.140 or later, and its clause goes before `ProcessError`, which it subclasses.

```python
import asyncio
from claude_agent_sdk import (
    query, CLINotFoundError, ProcessError, ResultError, CLIJSONDecodeError,
)

async def main():
    try:
        async for message in query(prompt="Summarize build.log"):
            print(message)
    except CLINotFoundError:
        print("Claude Code CLI not found")
    except ResultError as e:
        print(f"Error result: {e}")
    except ProcessError as e:
        print(f"Exit code: {e.exit_code}")
    except CLIJSONDecodeError as e:
        print(f"Failed to parse response: {e}")

asyncio.run(main())
```